# Pre-send checklist for returning a tool result to running code

Run through this list before calling `client.messages.create` in the Python SDK to answer a programmatic tool call. In programmatic tool calling on the Claude API, Claude's script in the code execution container has called one of your tools and is waiting. The request that carries your result is the continuation. The feature works with code execution tool version `code_execution_20260120` or later on supported models such as `claude-opus-5-6`.

- [ ] **The last user message holds `tool_result` blocks and nothing else.** No other block type is allowed there.
- [ ] **`container` is set.** Copy the ID from the paused response into the top-level argument, as in `container="container_xyz789"`. The API rejects a continuation that has pending programmatic calls and no container ID.
- [ ] **`tools` matches the original request.** Claude and the running script can use, for the remainder of the turn, the definitions that this request sends.
- [ ] **The code execution tool is still listed.** The paused code needs this entry in order to resume:

```python
{"type": "code_execution_20260120", "name": "code_execution"}
```

- [ ] **`messages` contains the full history.** That means the original user message, the assistant turn and your result.
- [ ] **The replayed assistant turn includes both tool blocks:**

```python
{"type": "server_tool_use", "id": "srvtoolu_abc123",
 "name": "code_execution", "input": {"code": "..."}},
{"type": "tool_use", "id": "toolu_def456", "name": "query_database",
 "input": {"sql": "<sql>"},
 "caller": {"type": "code_execution_20260120", "tool_id": "srvtoolu_abc123"}},
```

- [ ] **The reply is prompt.** A pending call raises a `TimeoutError` inside the code after about 4 minutes, counted from the moment the code makes the call. The container's `expires_at` value falls later than that and is not the deadline.